`async_mcp_tool(tool, mcp_client)` is an Anthropic Python SDK helper that converts a Model Context Protocol (MCP) tool to a Claude API tool for the beta tool runner, `client.beta.messages.tool_runner()`. With an initialized MCP session named `mcp_client`:

```python
tools_result = await mcp_client.list_tools()
tools = [async_mcp_tool(tool, mcp_client) for tool in tools_result.tools]
```

The equivalents are `mcpTools(tools, mcpClient)` in TypeScript, `BetaMcp.ListToolsAsync(mcpClient)` in C#, `mcp.NewBetaTools(tools, session)` in Go, `BetaMcp.mcpTools(tools, mcpClient)` in Java, `BetaMcp::tools($tools, $mcp)` in PHP, and `Anthropic::Mcp.tools(tools, mcp_client)` in Ruby.